"Anthropic Education Report: How university students use Claude" describes how university students bring Claude into their academic work. The report is drawn from real conversations rather than surveys. It is one of four Anthropic Education Reports included in the "Collaborating with AI" collection on Claude Academy.